**Q: Am I right that, under the privilege-log-review skill's account, waiving fact work product doesn't by itself give up the opinion work product too?**

You are. Anthropic's privilege-log-review skill, in the litigation-legal plugin of the claude-for-legal repository, notes that courts typically separate work product into two kinds: opinion work product, which receives stronger protection, and fact work product. In the skill's words, "Waiver of fact work product doesn't automatically waive opinion work product." That distinction is how the skill explains why work-product waiver is narrower than attorney-client privilege waiver. It describes what courts typically do, and the skill still directs Claude to confirm the waiver doctrine of the particular forum before recommending production.